**Our app still calls Claude Opus 4.5 and it works fine. Do I actually need to change anything?**

Yes, before January 22, 2027, which is the date Claude Opus 4.5 retires. The model was released on November 24, 2025 and deprecated on November 23, 2026. Deprecated means it remains functional but is no longer recommended, which explains why your requests still succeed today. The recommended replacement is Claude Opus 5.6, the current Opus model. Anthropic publishes a Claude Opus 5.6 migration guide that covers what changes when you move from Claude Opus 4.5, so start there and schedule the switch ahead of the retirement date.